**Q: Someone mentioned a "24-hour cache" for Claude's structured outputs under Zero Data Retention. Does that mean my prompts sit around for a day?**

No. The cache holds the JSON schema only. Structured outputs, the Claude Platform feature that makes Claude's response follow a schema sent with the request, are rated "qualified" for Zero Data Retention (ZDR). The terms are:

- Your prompts are not stored.
- Claude's outputs are not stored.
- The JSON schema is cached for up to 24 hours.
- Restrictions apply to Covered Models.

Pay attention to how the 24 hours are counted. The window runs from the last time the schema was used, so it is measured from your most recent request with that schema and not from the first one.